**`is_virtual` maps to no Claude Tag setting**

`is_virtual` can sit next to the changed settings in the `updated_fields` of a `ccr_agent_updated` Activity Feed event. It reports that, before your API request, nobody had stored a setting or attached a Bundle on that Slack channel or workspace. Two values aren't treated as stored settings. One is the starting model of a code channel, meaning a channel started from another channel. The other is a reply mode that a person chose in Slack, even when a read returns it. The Claude Tag API is in beta for Claude Enterprise organizations only.